**Scope of `enforceAvailableModels`**

Claude Code's `enforceAvailableModels` key, which makes the `availableModels` allowlist apply to the **Default** option of the `/model` picker, may be placed in user, project, local or managed settings. That changes once an organization deploys any managed settings. From then on Claude Code reads the key from the managed source alone and ignores it in the developer's other files. The key requires Claude Code v2.1.175 or later.